**Odd one: my OAuth token for an MCP server was rejected, yet the server's tools still run in Claude Code. How?**

That happens when the login Claude Code stored has no refresh token. After the MCP server rejects the stored token with `401 Unauthorized`, Claude Code makes one connection attempt with no token at all. If the server responds to that attempt, its tools keep working even though you are signed out, and Claude Code deletes the token that was rejected. Had the server refused the tokenless attempt too, the outcome would be different: `/mcp` would list the server as needing authentication, and you would sign in again from its menu there.